`ant beta:sessions create` starts the first session in the NVIDIA OpenShell sandbox quickstart for Claude Managed Agents and, with `--transform id --raw-output`, returns a `sesn_...` ID. The agent and environment IDs it needs come from `claude-lock.json`, read with `jq`.

```sh
agent=$(jq -r '.resources["./agents/openshell-demo.md"].id' claude-lock.json)
environment=$(jq -r '.resources["./environments/self-hosted.yaml"].id' claude-lock.json)
session=$(ant beta:sessions create \
  --agent "$agent" \
  --environment-id "$environment" \
  --initial-event '{type: user.message, content: [{type: text, text: "..."}]}' \
  --transform id \
  --raw-output)
```

The OpenShell sandbox that belongs to the session is then located by selector:

```sh
sandbox=$(openshell sandbox list --selector "session=$session" --names)
```